Cleanup of the openshell-policy demo in anthropics/claude-quickstarts starts by stopping its three services (dispatcher, reviewer and audit collector) with Ctrl-C. Two commands then delete the demo's OpenShell sandboxes and its local state:

```sh
openshell sandbox list --selector app=openshell-policy --names | while read -r name; do openshell sandbox delete "$name"; done
rm -rf state/demo state/ocsf state/denied state/audit state/ledger.jsonl state/environments.yaml
```

These commands do not touch the agents and environments that `make apply` created, which stay in your workspace until you archive them in the Console.